**Saving the place where a Code session starts**

Each time Yuki begins work on her bioinformatics pipeline in Claude Desktop, she selects the same folder, chooses a worktree and picks a branch. On other days she reconnects to a cluster over SSH.

Environments remove that repetition. Claude Desktop v2.42304.0 (2026-10-15) added them to Code, though not yet in third-party deployments at that release. An environment is a saved folder, SSH host, cloud environment or Remote Control machine, and each folder carries a worktree and branch setting. Yuki picks one when she starts a session.

The quickest way to make one is from a session that is already set up properly. "Save as environment" at the top of a session saves where that session started.